MCP tunnels became generally available on Claude Enterprise, according to an announcement from Anthropic in the Claude changelog. The entry is titled "MCP tunnels are now generally available on Claude Enterprise" and lists the product as Claude and the account type as Enterprise. An MCP tunnel links Claude to MCP servers that sit inside an organization's private network. Before general availability, tunnels were offered in a research preview.